**Claude Code before v2.1.268: missing GitHub connection reported as a temporary failure**

Versions of Claude Code earlier than v2.1.268 mislabeled one cause of a failed cloud session launch. When no GitHub account was connected to the Claude account, or the connection had expired, they described it as a temporary failure of the Claude GitHub App check and suggested retrying or installing the app. Neither step connects a GitHub account. From v2.1.268, Claude Code says "GitHub isn't connected to your Claude account" and points to `/web-setup` or https://claude.ai/connect-github.